**The Zoom plugin's event-handling guide for the Zoom Video SDK for Web**

The Zoom plugin is a partner-built Claude plugin in Anthropic's knowledge-work-plugins GitHub repository, made for planning, building and debugging Zoom integrations. Its video-sdk skill contains a guide to handling events in the Zoom Video SDK for Web. Under the heading "Critical Events (Must Handle)", the guide collects five groups of events: connection, participant, video, audio and screen share. It describes these events as essential for any Video SDK application and gives JavaScript handler examples for each group.